**I'm writing a type for the objects that come back from the memory version history endpoint. What are the fields?**

List Memory Versions, a beta endpoint of the Claude API, returns `memory_version` objects, each recording one change to a memory. These fields are not optional:

- `type`: `"memory_version"`
- `id`: the version's unique identifier (`memver_...`)
- `created_at`: when it was written, in RFC 3339 format
- `memory_id`: the memory it belongs to (`mem_...`)
- `memory_store_id`: the store it belongs to (`memstore_...`)
- `operation`: `created`, `modified` or `deleted`

Seven more are optional: `content`, `content_sha256`, `content_size_bytes`, `created_by`, `path`, `redacted_at` and `redacted_by`. Each of the seven can be `null` under some condition, so model them as nullable.